A freelance web developer has added ready-made video calls to a client's site. Before launch night she wants one short checklist of what usually breaks and how to fix it.

The Zoom plugin has one. It is a partner-built Claude plugin for planning, building and debugging Zoom integrations, kept in the anthropics/knowledge-work-plugins GitHub repository. Its ui-toolkit skill includes a "Common Issues" troubleshooting page of quick diagnostics for the Zoom Video SDK UI Toolkit (Web):

```
partner-built/zoom-plugin/skills/ui-toolkit/troubleshooting/common-issues.md
```

The page is arranged by symptom, so she can go straight to what she sees. It has five entries: CSS not loading or an unstyled interface, server-side rendering or Next.js errors such as "window is not defined", a session that doesn't join, a blank or cropped interface, and a request for granular UI components. Every entry ends with a fix.